**We leave long agent jobs running overnight with nobody watching. Do I need my own watchdog process to tally spend and kill them?**

Claude Managed Agents (beta) has this built in. Pass the optional `budget` field when you create the session, and it acts as a hard spend ceiling. The platform continuously prices what the session consumes at public list rates, a running total called the list cost, and it stops issuing new model requests once that total reaches the budget. One detail matters for planning: a request already in flight when the cap is crossed still completes, so the final list cost can land a fraction past the budget. The session then pauses and goes idle instead of terminating. The field has to be set at creation, since a session that starts without a budget can't get one later.